**Format of the IDs in `sources.reply_mode.slack_grid_channel` for Claude Tag Slack channels?**

They are Slack's own identifiers. In the Anthropic Terraform provider's `anthropic_beta_claude_tag_slack_channel` resource, which represents a Slack channel set up for Claude Tag, `sources.reply_mode.slack_grid_channel` has a single read-only attribute named `slack`, described as "Slack's own identifiers for the channel under that other workspace."

Two read-only strings sit inside `slack`. The first, `channel_id`, is Slack's identifier for the channel and starts with `C` or `G`, such as `C0456EFGH`. The second, `workspace_id`, is Slack's identifier for the workspace the channel is in and starts with `T`, such as `T0123ABCD`. These differ from the `slch_` and `slws_` identifiers used in the neighbouring `slack_channel` and `slack_workspace` blocks.